Kwame, a mechanical engineering student, wants to get AI "figured out" in one weekend, collect a set of tricks, and never think about it again. He asks a friend whether one course will finish the job.

Claude Academy's AI Fluency for Students course frames the matter differently. Among the key takeaways of Lesson 5, "Being the human in the loop," it describes AI Fluency as a journey of continuous learning and ethical development. Two things keep developing in that description: what a person knows about working with AI, and how they handle its ethical side.

The lesson supports this ongoing work. One of its goals is to build a framework for continued growth in AI Fluency, and it encourages regular reflection on AI practice. Kwame can complete the course and then keep revisiting his approach as his studies and work change.